**Making a Bedrock coordinator follow new versions of an agent**

Leaving the version out does not make a coordinating Managed Agents agent on Amazon Bedrock track new versions of an agent it references. The reference remains at whatever was latest when the agent was added, until `id` or the entry's list position changes. Deleting a value keeps the current version. Tracking requires passing in the referenced agent's own `version`. The field, 1 or higher when given, is `multiagent.coordinator.agents.agent.version` in the Anthropic Terraform provider's `anthropic_beta_bedrock_agent` resource.

```terraform
agents = [{
  agent = {
    id      = anthropic_beta_bedrock_agent.worker.id
    version = anthropic_beta_bedrock_agent.worker.version
  }
}]
```